**Q: I'd like Claude to help me dig through my website traffic and my ad spend, and both live in Google's tools. Is there something in the Claude marketplace for that, and will it cost me anything?**

Look at Flai Google, a plugin in the Claude marketplace made by FlaiData. Its stated purpose is analysis of Google Analytics and Google Ads, which covers both halves of what you describe: the traffic side and the advertising side. The listing describes the plugin as free and open-source, so the plugin itself carries no price. If you are browsing by category instead of searching by name, Flai Google appears under two headings, Marketing and APIs.